**Q: What does CI in anthropic-sdk-python catch for breaking changes, and what does it miss?**

CI runs two checks against a base. The base is the `breaking-change-baseline` tag when the repository has one, and otherwise `main`. With neither, the job skips.

`scripts/detect-breaking-changes.py` flags public symbols removed since the base.

`scripts/detect-breaking-changes`, without the extension, checks out the base's `tests/api_resources`, `tests/test_client.py` and `tests/test_response.py`. It then runs `./scripts/lint` to see whether those old tests still type-check against your branch.

Neither check sees a changed signature in a hand-written helper. If your change includes one, the repository's CLAUDE.md says to call it out yourself.